Giving one RBAC Group its Claude Code managed settings for the first time and replacing the ones it already has are done with the same request. In the beta Claude Code Managed Settings API, that request is Set RBAC Group Claude Code Managed Settings:

```
POST /v1/organizations/claude_code/managed_settings/rbac_groups/{rbac_group_id}
```

Reading the group's settings back uses `GET` on the identical path, an operation named Get RBAC Group Claude Code Managed Settings.